**Q: Being asked to answer cold wears me out, and I also need another subject in my bar practice. What happens in the law-student plugin if I change both things?**

The `customize` skill of the law-student plugin (Anthropic's claude-for-legal repository) describes both outcomes. Switch your learning style from Socratic to summary-first, and `/socratic-drill` won't ask you to answer first: it presents the rule and an example, then quizzes you on application. Add a bar subject, and `/bar-prep-questions` includes it in rotation, weighting it higher if you mark the subject weak. Both edits go through `/law-student:customize`, which is set up to handle one change at a time, so expect to make them in sequence.